To provision Claude users and groups from an identity provider with SCIM directory sync, a parent owner or admin in centralized management (beta, Enterprise plans) opens Identity providers once the company has enrolled. To verify the email domains that users sign in with, or to limit connectors on company domains to accounts in the enterprise (connector domain restriction), the page is Domains. Single sign-on for Claude and Console spans the two pages, Identity providers and Domains, with Require SSO chosen domain by domain.